**Q: I've built a debugging setup in Claude Code, and a colleague wires up our internal tools. What does Anthropic suggest plugins can do for people like us?**

Three of the use cases in Anthropic's October 9, 2025 announcement of Claude Code plugins are relevant. Sharing workflows is one: developers who build debugging setups, deployment pipelines, or testing harnesses can share them with others. Connecting tools is another: teams that link internal tools and data sources through MCP (Model Context Protocol) servers can use plugins with the same security and configuration protocols to speed up the process. The third is bundling customizations, where framework authors or technical leads package multiple customizations that work together for specific use cases.